No person or role, not even Anthropic's, can permanently delete a `slab/` object version in a customer-owned Amazon S3 bucket under the Enterprise Frontier Safeguards (EFS) beta. That power belongs to the lifecycle rules alone, and those rules, like versioning and the bucket policy, are beyond the reach of Anthropic's roles. The protection lasts under two conditions. Versioning must stay on, and the policy must retain the statement denying `s3:DeleteObjectVersion` under `slab/`, named `NobodyHardDeletesSlabVersions`.